**How do I compute where to split a Python `history` list so the last N exchanges skip Claude's compaction?**

Count two messages per turn and slice from the end. Anthropic's Python example for keep-tail compaction (Claude API beta, `compact-2026-09-04`), which summarizes older turns and resends recent ones verbatim, defines a turn as one `user` message plus one assistant reply:

```python
KEEP_TURNS = 2
split = -2 * KEEP_TURNS
older, recent = history[:split], history[split:]
```

With `KEEP_TURNS = 2`, the split lands four messages from the end, so `recent` begins with a `user` message. Pass `older` as `messages` in the compaction request. This arithmetic relies on two-message turns. If your history includes tool use, also check that each tool call and its result end up on the same side of the split.